On a streamed request, `anthropic.messages.create` (the Anthropic SDK's OpenTelemetry span for the call) can misbehave in two unrelated ways. If it never ends, your code neither read the whole stream nor closed it, so close any stream that you abandon early. If content mode, the setting that includes prompts and responses in spans, is on and the model response is absent, the stream wasn't read with `messages.stream()` or the equivalent method in your SDK language.